**Q: I never configured any protection on my `anthropic_federation_rule`, so a plain destroy should remove it, shouldn't it?**

Not by default. The `deletion_protection` argument of this resource in the Anthropic Terraform provider (public beta) defaults to `true`, so it is on even when your configuration never mentions it. While it is `true`, Terraform refuses to destroy or replace the federation rule. Either operation archives the rule, and an archived rule rejects token exchange.

Getting rid of the rule takes two steps. First set the argument to `false` and apply that change:

```terraform
deletion_protection = false
```

After that apply, you can destroy or replace the rule.